**`expiresAt` appears on both the create and the update builder**

`expiresAt` records when an MCP OAuth token expires, and the Anthropic Java SDK offers it on `BetaManagedAgentsMcpOAuthCreateParams` as well as `BetaManagedAgentsMcpOAuthUpdateParams`. These beta classes describe credentials in Claude Managed Agents vaults, the first for new credentials and the second for changes. In both places the argument is a `java.time.OffsetDateTime`, which `OffsetDateTime.parse` produces from a timestamp string.

```java
import java.time.OffsetDateTime;

BetaManagedAgentsMcpOAuthUpdateParams.builder()
    .accessToken("xoxp-new-...")
    .expiresAt(OffsetDateTime.parse("2026-05-15T00:00:00Z"))
    .refresh(refreshUpdate) // a BetaManagedAgentsMcpOAuthRefreshUpdateParams
    .build();
```